**Who the CoinDesk Data & Indices Connector is for**

The CoinDesk Data & Indices Connector in the Claude marketplace names three groups as its intended users: traders, analysts and researchers. Its listing describes them as people who need "comprehensive, cross-market digital asset intelligence through natural language". The markets in question include spot, futures and options, alongside indices, and the connector supplies both real-time and historical data on them.